**`--model` and `--judge-model` in `claude plugin eval`**

`--model <model>` picks the model for the agent under test in `claude plugin eval` (Claude Code v2.1.269 or later). Without it, the command uses each case's `model`, then `ANTHROPIC_MODEL` if that is set, then Claude Code's default. `--judge-model <model>` picks the model for the `llm` and `baseline` graders, which score the runs, and defaults to the model for background tasks.

```bash
claude plugin eval --model <model> --judge-model <model>
```